**Starting from zero or from a shell script: entry points to Claude Managed Agents**

Developers often try Claude Managed Agents (beta) with cURL and move to an SDK afterward. One detail shifts along the way. The `managed-agents-2026-04-01` beta header is required in both cases. With an SDK you can leave it out of your code for agents, environments, sessions, and vaults, because the SDK attaches it to every `client.beta.agents.*`, `client.beta.environments.*`, `client.beta.sessions.*`, and `client.beta.vaults.*` call.

Porting a script by hand is not the only route to working code. The `claude-api` skill can scaffold a new agent:

```text
/claude-api managed-agents-onboard
```

This runs as an interview. It explains the mental model first, which is the distinction between Agent configs and Sessions. From there it templates an agent config, configures environments and tools, and sets up the session loop. The interview ends by emitting runnable code in your language; the skill covers Python, TypeScript, C#, Go, Java, PHP, Ruby, and cURL for Managed Agents.

The skill has a second Managed Agents subcommand for a later stage, and the two are easy to tell apart:

| Situation | Subcommand | Result |
| --- | --- | --- |
| No agent yet | `managed-agents-onboard` | A scaffold for a new agent |
| An agent already exists | `managed-agents-secure` | A check of its settings against "Secure your Managed Agents deployment", with nothing changed |

`managed-agents-secure` is part of the skill as bundled with Claude Code.